A product designer uses Claude Code with an MCP server that requires her to sign in. Last week, when Claude started the sign-in, she finished in her browser and still had another question to answer in Claude Code. A teammate on a newer version says he never sees that extra step, and she wonders why.

The difference comes from their versions. Claude Code 2.1.353 added a second question inside Claude Code for these sign-ins. Claude Code 2.1.354 changed MCP sign-ins that Claude starts so that they finish from the browser again, without that second question. Once she updates from 2.1.353 to 2.1.354, a sign-in that Claude starts is completed from the browser, as it was before the question was added.